A farm co-op's crop-advice tool builds model names with a helper: if the deployment is on AWS, prepend `anthropic.`, and otherwise leave the name alone. The rule produces the wrong string on two of the three AWS routes to Claude Sonnet 5.5.

The prefix belongs to Amazon Bedrock, and it takes two forms. Claude Platform on AWS has none. A lookup by platform replaces the helper:

| Platform | Model ID |
| --- | --- |
| Amazon Bedrock | `anthropic.claude-sonnet-5-5` |
| Amazon Bedrock (bedrock-runtime) | `global.anthropic.claude-sonnet-5-5` |
| Claude Platform on AWS | `claude-sonnet-5-5` |

Outside AWS the ID stays plain. The Claude API, Microsoft Foundry, Claude Models on Google Cloud (Google managed), and Claude Models on Google Cloud (Anthropic managed) all identify Claude Sonnet 5.5 as `claude-sonnet-5-5`.